A resumption token, the value that continues a stopped turn in Resumable Messages (beta, Claude Messages API), is not issued for every response. A compaction request never receives one. No token is returned either when the resuming request would exceed the request size limit or would not fit in the context window. Short responses might come without one. This list is not exhaustive, since other conditions can prevent a token too.